Re-entering the saved API key in the in-app configuration window of Claude Desktop on third-party (3P), followed by an app restart, is required after any of these events:

* The macOS login keychain is reset.
* The Claude Safe Storage item is removed from the macOS keychain.
* The Linux desktop environment changes, since a key saved under GNOME Keyring can't be decrypted in a KDE session, or the reverse.
* The app is rolled back, since versions earlier than Claude Desktop 4.29.0 send the encrypted text as the key and the provider refuses it.